Priya manages platform costs at a logistics company. A teammate tells her that the API spending cap on one of their workspaces is no longer the number she agreed to, and she wants a record of the edit instead of asking around.

Anthropic's Compliance API keeps that record in its activity feed, which `GET /v1/compliance/activities` lists. When the amount of a workspace-level API spend limit is changed, the feed holds an activity of type `workspace_spend_limit_updated`, returned as a `WorkspaceSpendLimitUpdated` object. Priya can pass that type in the `activity_types[]` query parameter, which cannot be combined with `exclude_activity_types[]`.

Similar events have their own types. Creating a workspace limit is `workspace_spend_limit_created`, deleting one is `workspace_spend_limit_deleted`, and changing a per-member Claude Code limit amount is `workspace_member_spend_limit_updated`. Only the `workspace_spend_limit_updated` type answers her question about a changed workspace API amount.